**A teammate exited but the lead got no confirmation**

A teammate in a Claude Code agent team can shut down properly while the lead hears nothing about it. In this case the shutdown approval worked and the teammate exits, but Claude Code failed to write the confirming message to the lead's mailbox file. Only that confirmation is lost. The text that reports this situation is `The confirmation could not be written to team-lead's inbox.`